A podcast-editing startup is writing an internal wiki entry on where its show-notes generator runs. One of its Claude workspaces dates from before September 18, 2026, and another was made later. The author wonders whether one sentence describes both.

On Claude Platform on AWS, which Anthropic operates and customers access through an AWS account, Anthropic uses AWS infrastructure to process API requests, run model inference and store workspace content. That content includes prompts, outputs, files, Skills and batches.

The creation date matters. For workspaces created before September 18, 2026, 00:00 UTC, Anthropic might process requests, store data and run inference outside AWS. The wiki entry should therefore describe the newer workspace as running on AWS infrastructure and note the exception for the older one. It should also record that, for both workspaces, subservices might change without notice.